Amedeo Guffanti, Global Managing Director of JAKALA's Activation Business Line, described how Claude-based agents changed client discussions. The Activation business of the Milan data and AI company runs media, campaign, and engagement delivery for global clients. In Anthropic's case study of JAKALA, Guffanti said of talks with a chief marketing officer: "The conversation with a CMO is no longer 'when will we have the analysis?'" He continued: "It is 'the analysis is here, what do we want to do?'"